Ready to file a bug report, the maintainer of a chess coaching site compares two streaming events from the Claude Messages API. The event opening Claude's move-analysis tool call shows an object, `input: {}`, yet every later update for that call delivers text in `partial_json`. His merge function, which tries to fold each update into the object, keeps failing.

The mismatch is deliberate. In the `content_block_start` event of a `tool_use` block, the empty object only marks the block's slot in the content array. The value itself is built from the string fragments in the `input_json_delta` events.

His handler should leave the object alone, keep a separate string, append each `partial_json` fragment to it, and parse that string at `content_block_stop`. If the tool has `eager_input_streaming` set to `true`, the server does not validate the fragments, so the parse has to be guarded.